The console, the browser interface on a self-hosted Claude Managed Agents server, depends on single sign-on. For a trial on the Docker Compose stack, the release includes a mock sign-in provider. That provider gives an administrator's token to anyone who reaches it. On Docker Desktop, the sandbox containers that run agent tools can reach it, and under some Docker Engine releases before 28.3.3, so can machines on your network. Use it with throwaway data only.